**Tunnel OAuth configuration: storage, clients and cost**

Tunnel OAuth configuration holds the OAuth URLs for a tunneled MCP server in a Claude Enterprise connector setting. Both metadata documents, the authorization server's metadata and the MCP server's `/.well-known/oauth-protected-resource`, stay as they are. Use it with dynamic client registration or with your own OAuth client; the form selects **Your own OAuth client** at the moment the Owner switches the setting on. Its cost is a new connector, which means that members who were already connected must connect again.